**Does one workspace variable cover both beta cloud clients?**

*We use `Anthropic::AWSClient` and are adding `Anthropic::GoogleCloudClient`. `ANTHROPIC_AWS_WORKSPACE_ID` is already exported, so I assume the Google client just picks that up?*

Each client has its own variable. In the Anthropic Ruby SDK, `Anthropic::AWSClient` (Claude Platform on AWS) uses `ANTHROPIC_AWS_WORKSPACE_ID`, while `Anthropic::GoogleCloudClient` (Claude Models on Google Cloud, Anthropic managed) uses `ANTHROPIC_GOOGLE_CLOUD_WORKSPACE_ID`. As an alternative, both constructors accept `workspace_id:`:

```ruby
aws = Anthropic::AWSClient.new(workspace_id: "your-aws-workspace-id")
google = Anthropic::GoogleCloudClient.new(workspace_id: "your-google-workspace-id")
```

Both clients are in beta and ship in the main `anthropic` gem. The AWS client also requires `aws-sdk-core`, and the Google Cloud client needs `googleauth`.